**Tool result isn't under the attribute I guessed**

*Found `gen_ai.tool.call.arguments` on a tool span from our Claude Managed Agents session, so I went looking for the output under the same `gen_ai.tool` prefix. What's it actually called?*

The result uses an Anthropic-prefixed name: `anthropic.tool_result.content`. On the tool span, the OpenTelemetry span for a single tool use, the pair to read is:

```text
gen_ai.tool.call.arguments      what the tool received
anthropic.tool_result.content   what the tool returned
```

Both depend on the Full content mode (`content` in the SDK); Metadata only is the default. If the result seems cut off, check `anthropic.content.truncated`. A span holds up to 0.75 MB of content by default, and over the limit, tool spans drop blocks from the end of the result.